**Q: I created my AWS KMS key for Claude encryption. Is the Claude side the same for the API platform and for Enterprise?**

The two differ. Both start from the same place: a key in AWS KMS that you register in Claude for customer-managed encryption keys (CMEK). On Claude Platform, setup has three stages. You add the key, you verify it, and then you attach it to a workspace, so the workspace is the unit that uses the key. Claude Enterprise has no workspace attachment step. CMEK there covers the entire organization, and the organization can add just one key. The Claude Platform steps apply unless your Claude Console sidebar shows **Account managed by AWS**, in which case the separate setup for CMEK on Claude Platform on AWS applies.